**`auth.claude.com` accepts your app, so what is still missing?**

A team building on Linked billing, a Claude Platform beta, may have proven to Anthropic's authorization server (`auth.claude.com`) that requests come from their app, and still have no way to call the Claude API as the account that bills customers. The first proof is client authentication, and it covers only that server. What lets the back end call the Claude API as the operator service account is a separate piece of setup: the service account's own federation rule.